Before his first client call each morning, Dele, an account manager, skims his inbox, calendar and a team thread with a coffee in one hand. He would rather hear it all read back.

Voice mode in Claude, a beta feature for spoken conversations on Claude Mobile, Claude Desktop and the web, can use tools he has connected, such as Gmail, Google Calendar, Google Docs and Slack. He taps the sound wave symbol and asks Claude to catch him up on email, check his calendar ahead of the meeting, or summarize a thread, all without leaving the conversation. Connecting more than one tool requires a paid plan, since Free allows one.

Two limits apply. Some results can't be displayed on screen in voice mode, and calling on several tools at once can add a short delay.